A junior analyst at a brokerage submitted "What's the S&P 500 at today?" through the beta Message Batches API, with `claude-opus-5-5` as the model and a `get_stock_price` client tool in `params.tools`. He got back no price, only a block like this:

```json
{"type": "tool_use", "id": "toolu_01D7FLrfh4GYq7yT1ULFeyMV", "name": "get_stock_price", "input": {"ticker": "^GSPC"}}
```

Nothing is broken. A `tool_use` content block represents the model's use of a client tool, and a client tool is one that the developer's own code executes. His next step is to run `get_stock_price` with `{"ticker": "^GSPC"}` and return the answer in a subsequent `user` message:

```json
{"type": "tool_result", "tool_use_id": "toolu_01D7FLrfh4GYq7yT1ULFeyMV", "content": "259.75 USD"}
```

The `tool_use_id` repeats the `id` of the `tool_use` block, which ties the result to the call. This exchange describes client tools; server tools such as web search each behave in their own way.